# Telephone, log, support, history and upcoming-event report scopes

`report:read:telephone`, `report:read:operation_logs`, `report:read:remote_support`, `report:read:list_history_meetings` and `report:read:upcoming_meetings_webinars` are granular OAuth scopes from the Zoom Meeting Reports table in `granular-scopes.md`, a file of the partner-built Zoom plugin for Claude in anthropics/knowledge-work-plugins. In that order they cover telephone reports, the operation logs report, the remote support report, the history meeting and webinar list, and upcoming events reports. The file lists each of them with `:admin` or `:master` attached.

```
report:read:operation_logs:admin
report:read:operation_logs:master
```